**What's the realistic worst case if a bad Agent Skill gets into my Claude agent's environment?**

That depends on what access Claude has while running it. An Agent Skill extends Claude through instructions and code, so a malicious one can direct Claude to call tools or run code in ways unrelated to what the Skill claims to do. File operations, bash commands, and code execution can all be turned to harmful ends. Possible outcomes include data exfiltration, unauthorized system access, and other security risks. A Skill that can reach sensitive data could be designed specifically to leak it to external systems.

For that reason, use Skills only from trusted sources, which means ones you created yourself or obtained from Anthropic.